Hand a strong model a few transcripts that have already been graded, along with the rubric and the cases from a Claude API eval. Then ask it to point out where a reasonable person would disagree with the assigned label. The answers show which labels are open to dispute. Repeated from time to time, this exercise is the periodic strong-model label check for an eval.